A Zoom meeting bot should handle its recording lifecycle explicitly and "treat raw recording as a capability switch plus media subscriptions", according to the Meeting SDK Bot (Linux) guide in the partner-built Zoom plugin. In the guide's sample, a missing controller raises `recording_controller_unavailable`, a failed permission check raises `raw_recording_not_permitted`, and a failed start call raises `start_raw_recording_failed`. All three come from the `start()` method, which is paired with `stop()`:

```cpp
void start(IMeetingService* meetingService)
void stop(IMeetingService* meetingService)
```

The class that holds both methods is named `RecordingSession`.